In March 2026, Aisha ran her TypeScript tool server on several machines. When a client reconnected and reached a different machine, she could find no way to rebuild what the first one had known.

SEP-2567, a Final Model Context Protocol (MCP) proposal created 2026-03-11, noted this limit. The reference TypeScript SDK then had no public API for reconstructing a session on a different node, so multi-node deployments could not honor resumption even when a client attempted it. Issue modelcontextprotocol/typescript-sdk#1658 (March 2026) reported that `StreamableHTTPServerTransport` stored session state in private instance fields, with no API to rehydrate it from external storage.

The proposal removes sessions and the `Mcp-Session-Id` header. State that spans calls is named by an explicit ID: a tool such as `create_basket()` returns a `basket_id`, and later calls include it. Later protocol changes appear in the current MCP specification and its changelog.